An events coordinator at a trade association runs monthly online presentations through Zoom webinars. She wants a small app that sets up each new session and changes its details when a speaker moves.

The app's abilities depend on its OAuth scopes, which are permissions requested during authorization. For webinars, the scopes reference in the partner-built Zoom plugin for Claude (anthropics/knowledge-work-plugins) lists three. `webinar:read` views webinar details, `webinar:write` creates and updates webinars, and `webinar:master` gives full webinar access.

Creating and editing her own sessions falls under `webinar:write`, which as an unsuffixed scope is limited to the current user. If the app later handles webinars for everyone in the association's account, it would use the admin versions, which reach all account users: `webinar:read:admin`, `webinar:write:admin` and `webinar:master:admin`.